# Troubleshooting: `"thinking.type.enabled" is not supported for this model`

**Applies to:** Claude Sonnet 5.5 (`claude-sonnet-5-5`) on the Messages API, called through the Anthropic Python SDK.

**Symptom.** A request that turns on extended thinking, the reasoning Claude does before its final answer, raises an exception instead of returning a message. This call reproduces the problem:

```python
import anthropic

client = anthropic.Anthropic()

try:
    client.messages.create(
        model="claude-sonnet-5-5",
        max_tokens=4000,
        thinking={"type": "enabled", "budget_tokens": 1024},
        messages=[{"role": "user", "content": "Explain quantum computing."}],
    )
except Exception as e:
    print(e)
```

Printing the caught exception shows three things: the error code, which is 400; an error object holding a `type` and a `message`; and a `request_id`. Here the error's `type` is `invalid_request_error`, and its `message` is:

```
"thinking.type.enabled" is not supported for this model. Use "thinking.type.adaptive" and "output_config.effort" to control thinking behavior.
```

**Cause.** The request uses the legacy manual-budget form, in which the caller set a token allowance for thinking with `budget_tokens`. Claude Sonnet 5.5 does not accept that form.

**Fix.** Follow the two pointers in the error text. Change the thinking type to adaptive, which lets the model decide how much to think on each request, and steer how hard it thinks with an effort level in `output_config`:

```python
response = client.messages.create(
    model="claude-sonnet-5-5",
    max_tokens=4000,
    thinking={"type": "adaptive"},
    output_config={"effort": "medium"},
    messages=[{"role": "user", "content": "Explain quantum computing."}],
)
```

The `budget_tokens` key is removed entirely. Effort takes `"low"`, `"medium"`, `"high"`, `"xhigh"` or `"max"`, and `"high"` is the default.